**Symbolic links in plugin zip archives (Claude Desktop on 3P)**

Symbolic links don't belong in the zip archives of an HTTPS-hosted plugin marketplace; the archive should hold the actual files. How a link is treated depends on the app version. Claude Desktop 20.10192.0 or later swaps the link for a copy of its target, as long as the target file is in the same archive. On earlier versions, the link becomes a text file containing nothing but the other file's path.